# Worked example: which files does a Claude Code `Edit` rule match?

Claude Code `Edit` rules use gitignore patterns, and each rule is an allow rule (pre-approve), an ask rule (prompt) or a deny rule (block). Assume the rules below are in project settings and the session starts at the top of this tree, so the current directory and the primary working directory coincide:

```text
<current-directory>/
├── docs/
├── src/
│   ├── app.ts
│   └── deep/
│       └── a.ts
└── vendor/
    └── pkg/
        └── src/
            └── lib.js
```

**`Edit(src/**)`.** The result depends on the rule type, because this is a relative pattern with a single directory before `/**`. Allowing it approves `src/app.ts` and the rest of `<cwd>/src`, but not `vendor/pkg/src/lib.js`. Denying it or asking for it catches both files, since those rule types find a `src` directory at any depth below the current directory.

**`Edit(/src/**)`.** All three rule types agree: `src/app.ts` matches and the vendored file doesn't. `Edit(src/components/**)` is likewise held to its anchored location in every rule type.

**`Edit(**/src/**)`.** Both files match whatever the rule type. Use this shape to allow a directory name wherever it appears.

**`Edit(src/*)`.** A single `*` stays within one path segment and may be placed anywhere in a pattern, whereas `**` spans directories. The rule still reaches `src/deep/a.ts`: the `*` matches the directory `src/deep/`, and matching a directory includes the files beneath it.

**`Edit(/docs/**)`.** This selects the `docs/` folder in the tree, `<primary working directory>/docs/`. Neither `/docs/` at the filesystem root nor `.claude/docs/` inside the project is matched.